Folders called `variant_a` and `v1-better-prompt` sit next to `baseline` in the test output of a Claude-based fitness coaching app. Both contain complete results, yet the report lists only the baseline and prints no warning.

The names are the cause. The report builder used by the claude-api skill's `/claude-api build-eval` and `/claude-api hillclimb` workflows recognises only directories named exactly `baseline` or `v<N>`, such as `v1` and `v2`. Each directory holds one variant, a tested version of the app. Anything that doesn't match the pattern is silently ignored, even a name that starts correctly and adds a suffix.

Renaming the two folders to `v1` and `v2` brings them within the pattern. The descriptive wording moves to the first line of each folder's `change.md`, the file that records what changed and why.